**Making Claude Desktop available to every account on a Windows device**

A Windows PC used by several people, some of them standard users with no admin rights, needs Claude Desktop staged for the whole machine. Because the Claude MSIX package is per-user, the single-user command below reaches only the current account:

```powershell
Add-AppxPackage -Path "Claude.msix"
```

Covering all users on the device takes machine-wide provisioning, which is the job of `Add-AppxProvisionedPackage`:

```powershell
Add-AppxProvisionedPackage -Online -PackagePath "Claude.msix" -SkipLicense -Regions "all"
```